**Q: Our org switched Remote Control back on after Claude Code told me it "was turned off by your organization's policy". I've been waiting for my phone to reconnect by itself. How long does that take?**

It won't happen automatically. After that message, Remote Control, the link between your local Claude Code session and claude.ai/code or the Claude mobile app, doesn't reconnect on its own. Once your organization allows it again, run `/remote-control` in the session or `claude remote-control` in your shell.

Either command can still fail with `Remote Control is disabled by your organization's policy` until Claude Code on that machine has fetched the changed policy. An open session fetches the policy about once an hour, so an early attempt may be refused even though the setting has already changed.